A travel-planning assistant checks fares dozens of times per session. Its developer wants the earliest lookups gone but needs Claude to still see the five latest ones when comparing options.

On the Claude API, tool result clearing (`clear_tool_uses_20250919`) handles this. It belongs to context editing, the beta feature (header `context-management-2025-06-27`) that clears selected history server-side. The `keep` option sets how many recent tool use/result pairs survive after clearing happens; a pair is one tool call by Claude and the result returned for it. The API removes the oldest interactions first, so the newest are the ones preserved.

The default is 3 tool uses, two fewer than this product needs. She raises it in the Python value passed as `context_management`:

```python
context_management = {
    "edits": [
        {
            "type": "clear_tool_uses_20250919",
            "keep": {"type": "tool_uses", "value": 5},
        }
    ]
}
```

The clearing itself begins only after the separate `trigger` threshold, 100,000 input tokens by default, is exceeded.